`OTEL_LOG_TOOL_DETAILS=1` is the environment variable setting that controls whether `tool_parameters` appear in Claude Code's OpenTelemetry `tool_result` events. Claude Code 2.1.85, released on March 26, 2026, placed `tool_parameters` behind this gate, so the field is included only when the variable is set to `1`.

```bash
export OTEL_LOG_TOOL_DETAILS=1
```